**Q: Noteplan MCP server: does it handle calendar and reminders, or just notes?**

It handles both calendar events and reminders, according to its listing in the Claude marketplace. Noteplan is presented there as an MCP server for interacting with the NotePlan app on macOS, and the listing's wording is "Manage calendar events and reminders via native macOS integration." The route it names is the Mac's native integration, which fits the server's stated platform. This calendar and reminder support sits alongside the note features the listing describes, such as reading, creating and editing notes and tasks in NotePlan and searching across all notes.